A brand designer gave Claude her company's colors and components from a folder on her computer, and later had Claude refine them. She is now moving to a new machine with a zip file and expects the refined version to be waiting there.

An export from Claude Desktop on third-party (3P) doesn't move design systems that a user added on the computer. To bring one over, she copies its folder to the new device and adds the design system again. This restores only what the folder contains: the folders don't hold the changes that Claude made to a design system after she added it.

The other way to move, in which an administrator copies the application-data directory and related folders to the same paths on the new device, does include design systems that the user added.